Farah has five recurring jobs in Claude Code Desktop and reads their newest results every morning. Opening each task's detail page in turn takes more clicks than she'd like.

The sidebar's session list can show a **Scheduled** group with one row per scheduled task. Clicking a row opens the session of that task's latest run, where she can see what Claude did.

How the group appears depends on which layout her app has:

- **Current layout**: she opens the **Group and sort** menu, selects **Show**, then selects **Scheduled**. The group starts collapsed, so she clicks its heading to expand it.
- **Earlier layout**: the group is already in the session list, with nothing to turn on.

For a run older than the latest, Farah still uses the **History** list on the task's detail page. Local scheduled tasks require Claude Desktop 1.1.5368 or later.